**Seeing what Claude edited during a VS Code session**

To look over the files Claude edited in a Claude Code session in VS Code, you can open a diff tab that is read-only. Some files are left out of it; a file changed only by a shell command is one example. The tab needs Claude Code v2.1.334 or newer, and it can't be opened in terminal mode, where the extension launches the CLI in place of the chat panel. The command that opens it is Review Session Changes.